Kofi has taken over Claude administration at a regional bike-share operator. His predecessor linked Claude in Slack to the company's Google Cloud project without storing a key, and Kofi wants to know where to look after that link day to day.

What he inherited is a federated connection in Claude Tag, through which Claude proves its identity with a short-lived signed token. It was created on the **Federated agent access** page, but once connected it also appears as a connector. Kofi opens `claude.ai/admin-settings/claude-tag`, goes to **Claude's access**, and selects the **Claude's connectors** tab.

He manages the connection from there. He can choose where it applies from the connector's page, edit its allowed hosts through the connector's **Access from** table, and read the **Set by** column to learn which bundle to open if he wants to delete it.